**Q: I'm reading the response from Tres Finance's `triggerCommit` mutation. `status` is a Boolean, right? And what else comes back?**

Right. The tres-data-collection-commit skill in the TRES Finance plugin for Claude Code describes three returned fields for this mutation, which starts an on-chain data collection run called a commit. `status` is a Boolean: `true` means the commit was accepted and enqueued, and `false` means the trigger itself failed. `message` is a short human-readable string, such as `"Commit triggered"`. `commitId` is a UUID that identifies the run so you can reference it later. A successful trigger is reported like this:

```
  Status:    true
  Message:   Commit triggered
  Commit ID: c93a6d31-2f98-4eae-859f-80b010048fbd
```